**Idle compaction: conditions in Claude Code**

Idle compaction summarizes a long conversation you've left, and is on by default only when every condition holds:

- The session is an interactive terminal session, the VS Code extension's chat panel, or the desktop app's Code tab running on your machine or over SSH.
- `autoCompactEnabled` is on, and in VS Code and the desktop app `precomputeCompactionEnabled` isn't `false`.
- The conversation is on the one-hour prompt cache TTL.
- Its context has reached the token threshold, 200,000 by default.
- About an hour has passed since the last request, with your computer staying awake until then.